The Claude Code GitHub Action (`claude-code-action`), which runs Claude Code in GitHub workflows, has two kinds of trigger. The first is a mention: writing `@claude` in a comment on a pull request or an issue has Claude analyze code, implement changes, and push commits. The second is a prompt supplied to the action, which then runs automatically on any GitHub event.